An install line already in a Claude Code plugin's README can take two forms. One qualifies the plugin as `<plugin>@<marketplace>`, as in `/plugin install deploy-helper@acme-tools`. The other gives the name with `--marketplace <source>`, as in `/plugin install deploy-helper --marketplace acme/tools`. Either has to follow `plugin install` or the shorter `plugin i` on one line, spelled with `/plugin` or `claude plugin`. A line meeting these conditions satisfies the README `Advice` check in `claude plugin validate`, which exists in Claude Code v2.1.295 or later.